**Zoom Meeting SDK Web error 4013**

Error 4013 in the Zoom Meeting SDK for Web reports that the OBF or ZAK token, the credential that authorizes a join, was either left out or is invalid. The Zoom plugin in Anthropic's knowledge-work-plugins repository documents this response:

```json
{
  "meetingStatus": 3,
  "errorCode": 4013,
  "errorMessage": "The OBF or ZAK token is not provided or invalid. Make sure it's not expired or malformed."
}
```

It lists three fixes: check whether the token has expired, since OBF tokens do expire; confirm that the token's format is correct; and regenerate the token if it has expired.